`hooks/hooks.json` is the file in which a Claude Code plugin defines its hooks. Alongside the `hooks` object, the file may carry a top-level `description` field, which is optional; `"description": "Automatic code formatting"` is an example. Enabling the plugin merges its hooks with your user hooks and project hooks. Scripts that ship with the plugin are referenced from this file through `${CLAUDE_PLUGIN_ROOT}`, the plugin's installation directory.